Whose permissions should apply when three engineers and a PM are debugging together in one channel and all of them are directing Claude? Anthropic's view is that no one choice of person would always be correct. A second difficulty is that agents now work largely on their own, scheduling tasks for later and reacting to events well after the person who asked has logged off. These two factors, multiplayer teams and growing autonomy, are Anthropic's reasons for saying that the personal-assistant model of "act as the user" breaks down for Claude Tag, its shared-channel product.